**Learning a complex codebase by asking questions**

A new engineer who needs to understand a complex codebase can explore it simply by asking about its architecture, its dependencies, and its implementation details. Anthropic describes this approach under the heading "Accelerate onboarding" in its guide to scaling agentic coding across an organization. What makes it possible, in the guide's account, is agentic coding tools: AI systems capable of understanding context, planning approaches, and executing entire coding tasks.